A technical writer has finished answering Claude's questions about a release-notes skill and wants to know what the main file will contain. A skill is a set of reusable instructions for Claude, written in a file called SKILL.md. The `skill-creator` skill, in the skill-creator plugin of anthropics/claude-plugins-official, tells Claude to fill in these components based on the user interview:

- `name`: the skill identifier.
- `description`: when to trigger and what the skill does.
- `compatibility`: required tools and dependencies. This one is optional and rarely needed.
- The rest of the skill.

The `skill-creator` skill itself, for example, declares `name: skill-creator` at the top of its own SKILL.md. The writer's file will need an identifier and a description, and it can leave out `compatibility` if there are no required tools or dependencies to list.